**Giving the cloud sandbox access to a pull request**

Read access to the repository is what a GitHub account must have before Claude Code can review one of its pull requests in the cloud. Ultrareview, the research preview review started with `/code-review ultra` and a PR number, doesn't send the working tree up in this case. Its sandbox clones the PR straight from `github.com` with whichever GitHub account is connected to the user's Claude account. To link a GitHub CLI login to the Claude account, run `/web-setup`.